**Can every employee's profile be linked to their company's Claude organization?**

No. A customer's Claude organization can be linked by a single user profile, however many of its people use your product. This rule belongs to Linked billing, a beta feature of Claude Platform in which a customer approves your app so that your back end can bill Claude API usage to their organization. Products that created one profile per person can keep those profiles. The setup that Anthropic advises is an extra profile made for the customer's organization, which becomes the profile you link.